When a channel object from the Claude Tag API (beta, Claude Enterprise only) shows a Slack org ID starting with `E` in `slack.workspace_id`, the channel is stored under an Enterprise Grid's ID, not a workspace's. That can happen to a channel shared with the entire Grid, which is the set of Slack workspaces grouped under one company. The field is `slack.workspaceId` in Java, `slack.workspaceID` in PHP, and `Slack.WorkspaceID` in C# and Go. To fetch such channels, send that same Grid ID as `slack_workspace_id` to List Slack Channels.